The checklist for leavers at a car-rental comparison site has a single line about Claude: "Remove from organization, which shuts off everything they set up." A backend developer reviewing the list doubts that the second half is true.

She is right to doubt it. On Claude Platform, what happens to an API key when a user is removed depends on the key type:

- The user's personal keys stop working.
- Keys the user created in the Claude Code workspace stop working, since each is bound to its creator.
- Service account keys the user created keep working. They stop if the service account is archived.
- Other workspace API keys keep working.

The checklist needs a second line for the surviving keys. The Admin API can read existing keys and change their status, so the team can review those keys and update any that shouldn't stay in use.